The Evernote MCP server, offered through the Evernote plugin in the Claude marketplace, connects an Evernote account to AI tools and handles attached files in both directions. Its listing states that attached files can be downloaded and new ones uploaded. Two of the listed tools are named for attachments:

```
get_attachment
finalize_attachment
```